**`NODE_EXTRA_CA_CERTS` and the RDS CA bundle in the Claude apps gateway image**

`NODE_EXTRA_CA_CERTS` is the variable that must point at the Amazon RDS CA bundle inside the Claude apps gateway image, so that the gateway trusts its database's certificate when the connection string sets `sslmode=verify-full`. If the bundle was never copied into the image, or the variable doesn't point to it, the gateway on AWS exits at boot with a Postgres TLS certificate verification error. The repair is two Dockerfile lines, one copying the bundle and one setting the variable, followed by a rebuild, a push under a new tag, and a redeploy.